Planning a migration schedule depends on knowing what Anthropic has committed to about retiring a model. For Claude Sonnet 5, released June 30, 2026, the commitment is that retirement comes not sooner than June 30, 2027. Commitments of this kind exist for every Claude model, and Claude Platform records them next to each model's lifecycle status, so both can be checked at once. The page that holds them is called "Model deprecations" (https://platform.claude.com/docs/en/about-claude/model-deprecations).